**Q: Who is IDC's report on Claude Code meant for?**

Its intended readers are technology, engineering, and finance leaders. According to Anthropic, which sponsored it, the IDC Business Value Solution Brief for Claude Code was written for leaders facing two decisions: where agentic coding, meaning the use of coding agents like Claude Code, fits in their organization, and what to measure as they adopt it. The study looks at how four U.S. organizations use Claude Code across the software development life cycle. Anthropic described the audience in its December 3, 2026 article, "Understanding the business value of Claude Code."